**The `calc(Nem / 14)` pattern**

`calc(Nem / 14)` is how the CSS of the Claude button (Claude Platform OAuth, beta) expresses each dimension that scales. N stands for the size in pixels when the text is 14 pixels. A change to `font-size` therefore resizes these dimensions together.

```css
.claude-button {
  gap: calc(10em / 14);
  min-height: calc(40em / 14);
  padding: calc(8em / 14) calc(12em / 14);
  border-radius: calc(8em / 14);
}
.claude-button svg {
  width: calc(20em / 14);
  height: calc(20em / 14);
}
```